**Clearing a stray link under Claude Code's temp directory**

A Bash result of `task output swap refused` in Claude Code can be resolved in two ways, and both end with a restart. One is cleanup: look at the project's folder inside the temp directory, such as `/private/tmp/claude-501/-Users-you-my-project`, and if it turns out to be a symbolic link or a directory that doesn't belong, delete that entry. Take care to delete the link and not what it points to. The other way skips the cleanup and gives Claude Code a fresh directory to work in, which you name in the environment variable `CLAUDE_CODE_TMPDIR`.